**Q: What should `setup.skip` be on the first sync when a reused Argo CD Application installs the replacement for a compromised Claude Enterprise MCP tunnel?**

Set it to `false`, but record the value that you have now before you change it:

```yaml
setup:
  skip: false
```

The change is temporary. After the first successful sync, restore your earlier `setup.skip` value and restore automated sync, which you turned off before stopping the compromised stack. Make this edit in the Application together with the new `tunnel.id`, `tunnel.domain` and `tunnel.connectTokenSecret`, after the Owner creates the new tunnel and before you install. The Application keeps its name.